**Q: I thought Claude Code spotted duplicate MCP servers purely by name. Why is a plugin's server treated as a duplicate of mine when the names differ?**

Name matching covers only part of it. Among the three installation scopes (local, project and user), Claude Code identifies duplicate MCP (Model Context Protocol) servers by name. Plugin-provided servers and claude.ai connectors are compared by endpoint instead. If one of them points at the same URL or command as an enabled server with higher precedence, it counts as a duplicate, whatever it is called. All three scopes rank above plugins, so Claude Code connects once and uses your enabled definition.